**Endpoints the environment worker calls for self-hosted sandboxes**

To orchestrate sessions with self-hosted sandbox environments, the SDKs and CLI for the Claude API include a pre-built environment worker. That worker makes certain beta API calls on its own, so a developer has no need to send them by hand. It polls with `GET /v1/environments/{environment_id}/work/poll` (Poll for Work), acknowledges with `POST /v1/environments/{environment_id}/work/{work_id}/ack` (Acknowledge Work), and sends `POST /v1/environments/{environment_id}/work/{work_id}/heartbeat` (Record Heartbeat).